**Updating a memory in a Managed Agents memory store is a PATCH or PUT, right?**

No, it's a `POST`. In the beta Memories API for Claude Managed Agents, one memory is addressed by adding its ID after the store's memories path, and three methods work on that address:

```
GET    /v1/memory_stores/{memory_store_id}/memories/{memory_id}
POST   /v1/memory_stores/{memory_store_id}/memories/{memory_id}
DELETE /v1/memory_stores/{memory_store_id}/memories/{memory_id}
```

`GET` retrieves the memory, `POST` updates it and `DELETE` deletes it. Watch the path when you send `POST`: with `{memory_id}` at the end it updates an existing memory, while `POST` to `/v1/memory_stores/{memory_store_id}/memories` without a memory ID creates a new one.